**Q: A colleague says that at Anthropic both editing a federation issuer and archiving one are POST requests, with archiving on its own sub-path. Did she get that right?**

She did. In Anthropic's beta Organization API, Update Federation Issuer is a `POST` to the issuer's path:

```
POST /v1/organizations/federation_issuers/{federation_issuer_id}
```

Archive Federation Issuer is a `POST` to the same path with `/archive` appended:

```
POST /v1/organizations/federation_issuers/{federation_issuer_id}/archive
```

Neither endpoint accepts an Admin API key. Each one requires an OAuth access token that has the `org:admin` scope, which you get by running `ant auth login --scope org:admin` or from a workload identity federation rule.